A regional logistics company keeps its mail on an Exchange server in its own building. The office PCs run a volume-licensed Outlook 2019, and dispatchers read email on iPhones and Android phones. The operations director asks whether staff can get Claude inside Outlook.

With this setup they cannot. Claude for Outlook requires Exchange Online through Microsoft 365, and mailboxes hosted on Exchange on-premises are not supported. The clients are a second obstacle: Outlook 2016 and 2019 perpetual or volume-licensed editions are unsupported, and so are Outlook on iOS and Outlook on Android.

For the add-in to work, the mailboxes must be on Exchange Online through Microsoft 365, and staff must use a supported client: Outlook on the web, or Outlook on Windows or Mac with a Microsoft 365 subscription (macOS 13.3 or later on a Mac).